**How to keep a Zoom Meeting SDK for Android build stable across updates**

The Zoom plugin in the anthropics/knowledge-work-plugins repository (under `partner-built/zoom-plugin`) is a Claude plugin for planning, building and debugging Zoom integrations. Its Meeting SDK skill includes an Android versioning and compatibility reference, which sets out three practices for teams that build on the Zoom Meeting SDK for Android.

1. **Pin the exact version.** Fix the exact SDK artifact version in Gradle. As a point of orientation, the local SDK package that the reference records as observed is `v6.7.5.37500`, and its docs baseline is the Meeting SDK Android docs tree that was current when it was crawled.
2. **Track additions between releases.** Keep a record of the enums and interfaces that are added from one SDK release to the next.
3. **Validate custom UI flows after each update.** Run this check every time the SDK changes, not only once.

The third step singles out custom UI for a stated reason. According to the reference, custom UI flows have a higher break risk than the default UI when the SDK is updated. An app that relies on custom UI therefore has more to re-check after a version change than one that uses the default UI.

As an illustration, a team pinned to `v6.7.5.37500` that decides to move to another release would set the new exact version in Gradle, note which enums and interfaces were added since the pinned release, and then validate its custom UI flows against the updated SDK.